The seller clicks "yes" when an online auction site's agent proposes lowering a reserve price, yet the listing never changes. The developer's Python code passed the approval along and assumed the platform would do the rest. For a custom tool in Claude Managed Agents, the client runs the tool itself. When an `agent.custom_tool_use` event has `evaluated_permission == "ask"` and the user approves, two events go out in order: a `user.tool_confirmation` with `"result": "allow"`, and then, after the client has run the tool, a `user.custom_tool_result` with its output.

```python
client.beta.sessions.events.send(
    session.id,
    events=[{"type": "user.tool_confirmation", "tool_use_id": event.id, "result": "allow"}],
)
client.beta.sessions.events.send(
    session.id,
    events=[{
        "type": "user.custom_tool_result",
        "custom_tool_use_id": event.id,
        "content": [{"type": "text", "text": call_tool(event.name, event.input)}],
    }],
)
```

Here `call_tool` is the developer's own function. This simple version still runs the tool if an interrupt closes the call while the seller is deciding.